**Q: I'm the Primary Owner of our Claude Enterprise organization, and the "Enable" button under HIPAA Compliance is grayed out. Is something broken?**

Not necessarily. Some Enterprise organizations can't turn on HIPAA from organization settings, and for them the button appears grayed out. Hover over "Enable" (in Organization settings > Data and privacy > HIPAA Compliance) and a message will tell you what to do next. If that message directs you to Anthropic Support, contact them and request HIPAA.

Sending the request doesn't enable anything on its own. Your organization isn't HIPAA-enabled until a checkmark appears in the HIPAA Compliance section.